# Retrospective: why "under 50 words" did little for our Claude API product blurbs

Our catalog tool asks Claude for a short blurb per product, and editors found the wait too long. We worked from one principle of the Claude API: the fewer tokens the model must read and write, the sooner the response is done. That applies to the input prompt and to the expected output. Three attempts followed.

**Attempt 1: a word limit.** We added "Keep it under 50 words." This was the weaker way to phrase the request. LLMs count tokens instead of words, so an exact word count or a word ceiling is less effective than a limit on sentences or paragraphs. We replaced it with "Be concise. Write two sentences." Directly asking Claude for brevity is a recommended way to shorten its output.

**Attempt 2: a low `max_tokens`.** This parameter places a hard cap on the length of the generated response. When a response reaches the cap, the API cuts it there, even mid-sentence or mid-word, so our blurbs needed repair before publishing. The technique usually suits multiple-choice or short-answer responses whose answer comes first. A blurb has to be read to its end, so we raised the cap again.

**Attempt 3: a smaller prompt.** Removing repeated instructions and irrelevant detail was safe. Removing the line that described our audience was not. Claude has no context on a use case beyond what it is given, and it might not infer what was intended when instructions are unclear. We restored that line.

**Final state.** The prompt is concise but complete, and it limits length by sentence count. Reaching it took several rounds, which is expected: balancing prompt clarity, output quality and token count might require experimentation.